A freelance video editor named Tomasz sees that stock footage can be searched and licensed from inside Claude, and he wonders whether clicking the install button is all it takes. He has never held a subscription with the stock agency.

Installing alone will not be enough. The Getty Images listing in the Claude marketplace says: "An existing Premium Access subscription or Editorial Subscription permission is required—contact your Getty Images representative with any questions." The Getty Images MCP server, the connector that lets Claude search and license Getty Images content, depends on one of those two arrangements being in place already. Before planning a project around it, Tomasz should find out whether he or the studio hiring him holds Premium Access or Editorial Subscription permission. Questions about that go to a Getty Images representative.